Some time ago Daniel, a lab informatics specialist, installed a connector plugin from Anthropic's life sciences collection for Claude Code. He notices that it has stopped receiving updates and that it no longer appears in the listing.

The explanation is a change in the repository itself. The GitHub repository anthropics/life-sciences, home of the Life Sciences Marketplace for Claude Code, has been refocused on skills, which are domain-specific workflows that extend Claude's expertise. As a result it no longer carries MCP connector plugins. Its README tells anyone in Daniel's position what follows: "If you installed one, it will no longer update from this marketplace."

The old files are still reachable. Earlier versions remain available in the git history of anthropics/life-sciences, so Daniel can look through the repository's past commits to find the plugin as it was.